BlackRock Advisor Center can stress test a portfolio inside Claude. The connector's listing says it handles historical or hypothetical scenarios and shows which positions drive the outcome. Two of the listing's example prompts for advisors cover this capability: "Stress test this portfolio against a 20% market drop" and "How would this portfolio hold up in a recession or if rates rise?"